**Same Terraform coverage on every cloud?**

*I figured the `anthropics/anthropic` provider manages an identical resource set wherever Claude runs. We're on Bedrock Managed Agents, and a sister team uses Claude Platform on AWS.*

Coverage differs by platform, so your two teams get different sets. When the Claude Platform Terraform provider launched in beta on December 3, 2026, it could manage agents, memory stores, and memories on Claude Managed Agents on Amazon Bedrock. That is your list.

Your sister team has a different scope. On Claude Platform on AWS, and likewise on Claude Models on Google Cloud (Anthropic managed), the provider could manage many of its supported organization and Managed Agents resources. "Many" is short of all, so they should confirm each resource type before sharing a module across platforms.